# How to track artifact folder structure from the Compliance API feed

Folders for Claude artifacts have tagged IDs of the form "cfld_...". Two activity types in the Compliance API feed, `GET /v1/compliance/activities`, report where a folder sits.

1. Request both types, and keep paging until `has_more` is `false`:

```
GET /v1/compliance/activities?activity_types[]=claude_artifact_folder_created&activity_types[]=claude_artifact_folder_moved
```

2. For each `claude_artifact_folder_created` record, read `claude_artifact_folder_id` for the new folder and `parent_claude_artifact_folder_id` for the folder it was created directly inside. The parent field is absent when the folder was created in no other folder.

3. For each `claude_artifact_folder_moved` record, update the folder's parent from `parent_claude_artifact_folder_id`, the folder that directly contains it after the move. An absent value means it was left in no other folder.

4. Apply the records in time order. This Python sketch keeps a map from each folder to its direct parent:

```python
parent_of = {}

def apply(activity):
    if activity.get("type") in ("claude_artifact_folder_created",
                                "claude_artifact_folder_moved"):
        folder = activity["claude_artifact_folder_id"]
        parent_of[folder] = activity.get("parent_claude_artifact_folder_id")
```

A move into, out of or between folders is recorded whether the owner or someone else made it, and whether or not a folder is shared. `moved_by_owner` tells the two apart: true for the owner, false for anyone else.

Expect one record per moved folder. The artifacts and subfolders inside travel with it and get no move records of their own, which suits a map of direct parents because their entries stay valid.

Treat `previous_parent_claude_artifact_folder_id` with care. It names the direct container before the move, but its absence has two meanings: the folder was in no other folder, or the earlier container could not be determined.